A field-service app uploads technicians' photos and manuals over raw HTTP. The developer maintains a lookup table that guesses each file's type from its extension, and she also cannot find any expiry date in the responses she gets back.

Both annoyances trace to the `files-api-2025-04-14` beta header that her requests still send to the Files API on Claude Platform. With that header, `Content-Type` on the uploaded file part is required, and file objects do not return `expires_at`, the timestamp at which a file expires.

Dropping the header changes both. `Content-Type` on the file part becomes optional, and the type is detected when she omits it, so the lookup table can go. `expires_at` is then always present on file objects, with `null` meaning the file has no expiration. List pagination changes as well, to `page` and `next_page`.